**1030 tokens in, 350 tokens out: a sample image request**

One image and a short question came to 1030 input tokens in Anthropic's Messages API vision example on `claude-opus-5-6`, and the description that came back used 350 output tokens. Those counts belong to that example and appear in the `usage` object as `input_tokens` and `output_tokens`. The reply finished with `stop_reason` set to `end_turn`. To read the description, look in the `text` block of the `content` array, since image requests return the standard message format.